**Version guide: bootstrap changes that Claude Desktop applies without a restart**

When a bootstrap server (an organization's HTTPS endpoint for per-user Claude Desktop settings) returns new values, some take effect while the app keeps running. The set grows with the app version.

| Claude Desktop version | Changes that need no restart |
|---|---|
| Base set | A few settings, such as the banner, display name, token limit, `relaunchEnforcementHours`, and `configRecheckIntervalMinutes` |
| 20.3155.0 or later | The egress allowlist |
| 20.10192.0 or later | Changing `autoModeEnabled`; turning on `artifactsEnabled`, `artifactsDesignEnabled`, or `artifactsSlidesEnabled` |
| 20.12914.0 or later | Changing `inferenceModels`; setting `artifactsDesignEnabled` or `artifactsSlidesEnabled` to `false`; adding a folder to `allowedWorkspaceFolders` without `isDefaultSelected` and without the `mode` `ro`; making a folder writable; removing `allowedWorkspaceFolders` |
| 20.24353.0 or later | Changing `organizationInstructions`, `defaultModel`, `disabledBuiltinTools`, `isLocalDevMcpEnabled`, `isDesktopExtensionEnabled`, `isDesktopExtensionSignatureRequired`, or `sshHostAllowlist`; changing the local Microsoft 365 connector's sensitivity labels; many changes to managed MCP servers |

Bundling matters. When one response also changes a setting that requires a restart, a newly enabled feature, a changed model list, and folder changes are held until that restart. The changes in the 20.24353.0 row likewise skip the restart only if nothing else in the response needs one.

That last row has two more conditions. An `sshHostAllowlist` edit loses its no-restart treatment if it removes the key or empties the list. The app also still asks for a restart when local MCP servers or extensions are turned off while a Code session has work running.